A lawyer who drafts handbook policies across several separate engagements wants each draft saved with the right one. The `policy-drafting` skill in Anthropic's employment-legal plugin (repository anthropics/claude-for-legal) handles this through matter workspaces. Claude checks `## Matter workspaces` in the practice-level CLAUDE.md. If `Enabled` is `✗`, the default for in-house users, it uses practice-level context only and the matter machinery stays invisible. If it is enabled and no matter is active, Claude asks which matter the work is for, and the user either says `practice-level` or runs:

```
/employment-legal:matter-workspace switch <slug>
```

Claude then loads that matter's `matter.md` for context and overrides, and writes outputs to `~/.claude/plugins/config/claude-for-legal/employment-legal/matters/<matter-slug>/`. The skill tells it not to read another matter's files unless `Cross-matter context` is `on`.